# How to choose an exception when writing code for the Anthropic C# SDK

These steps follow the contributor guidance in `CLAUDE.md` of `anthropics/anthropic-sdk-csharp`, the official C#/.NET SDK for the Claude API.

1. **Start from the types that exist.** New code reuses the current exceptions. It doesn't add types, and it doesn't throw BCL (.NET base class library) exceptions for SDK conditions.

2. **Use `AnthropicInvalidDataException` for data that doesn't fit the models.** The cases are JSON that can't be deserialized, a `Validate()` that fails, a required field that is absent, and a wire shape that a helper has no way to interpret. No other type is thrown as often by the SDK's hand-written code.

3. **Leave status codes to the factory.** HTTP-status mapping belongs to `AnthropicExceptionFactory`, which picks the concrete `AnthropicApiException` subclass for a non-2xx response. It chooses among `AnthropicBadRequestException`, `AnthropicUnauthorizedException`, `AnthropicForbiddenException`, `AnthropicNotFoundException`, `AnthropicUnprocessableEntityException` and `AnthropicRateLimitException`. Other statuses fall to `Anthropic4xxException` or `Anthropic5xxException`, and whatever remains becomes `AnthropicUnexpectedStatusCodeException`.

4. **Know the cases where standard .NET types are intended.** These sit deliberately outside the `AnthropicException` family. A bad argument at a public entry point is an `ArgumentNullException` or `ArgumentException`. An operation that a platform client can't offer throws `NotSupportedException`. Cancellation and client-side timeouts surface as `OperationCanceledException` or `TaskCanceledException`.

5. **Preserve the cause.** When an SDK exception is raised because of another exception, keep the original as `InnerException`.